A verification skill in Claude Code performs four steps on a change that Claude has finished. It runs the test suite. It reads the diff. It checks that no test was weakened just to make things pass. Finally, it reports a pass or a fail and attaches the evidence for that result. The skill is a folder with a `SKILL.md` file, and its description is what triggers this sequence.